A ticketing company's developer plans to push a new add-on to Claude in the support team's Slack channel at noon, in the middle of a concert sale. He assumes it is a harmless settings change.

Two effects of updating a Claude Tag Bundle's plugins argue for more care. A Bundle gives Claude tools in the Slack channels and workspaces it is attached to, and its plugins are changed through the Claude Tag API, a beta for Claude Enterprise organizations only.

First, an added plugin executes code: its hooks and MCP servers run in the sessions that use the Bundle. Second, the update can interrupt work by ending a session that is running in a channel using the Bundle and starting a new one in its place. He can review the plugin's hooks and MCP servers beforehand and schedule the update for a quieter hour.